During testing, a freelance developer sees that her Zoom App loads the shared agenda correctly in small-group rooms but finds nothing for people who stay in the main room. Her code looks the agenda up by `parentUUID`, the original meeting's UUID. In the Zoom Apps SDK, that value is set in breakout rooms and null in the main room, so her main-room lookup has no usable key.

The breakout room examples in the Zoom plugin for Claude solve this with a fallback to `meetingUUID`, the identifier of the current room:

```javascript
const { meetingUUID } = await zoomSdk.getMeetingUUID();
const context = await zoomSdk.getMeetingContext();
const parentUUID = context.parentUUID || meetingUUID;
```

Here `context` comes from `zoomSdk.getMeetingContext()`. Inside a breakout room the expression returns `context.parentUUID`, and in the main room it returns that room's own `meetingUUID`.